`thinking` blocks from Claude Mythos 5.2 (`claude-mythos-5-2`) hold the model's earlier reasoning, and two rules govern sending them back through the Messages API. First, pass them back unchanged on every turn, and include the empty ones. Second, mind the account: the API drops Claude Mythos 5.2 thinking blocks that were produced by another account. A stored conversation should therefore be replayed through the account that produced it, or through an account linked to that one.